Claude Code on Claude Enterprise has its own zero data retention (ZDR) offering, separate from the Legacy ZDR arrangement, which does not cover it. The offering is available only to qualified accounts on Claude Enterprise, and Anthropic must enable it separately. Its documentation, at https://code.claude.com/docs/en/zero-data-retention, applies to Claude Enterprise organizations only. It is the one exception to the rule that Claude Teams and Claude Enterprise product interfaces are not ZDR-eligible.